Hannah is wiring her team's self-hosted Claude Code sign-in service to the company login system. She expected to be handed a secret string, but the identity team tells her that their applications prove who they are with certificates.

Claude apps gateway works either way. The gateway is registered in the identity provider (IdP) as a confidential OAuth/OpenID Connect (OIDC) web application, and it has to authenticate itself to that IdP. One method is the client secret that belongs to the registration. If the IdP uses certificate credentials instead, the gateway authenticates with a certificate that Hannah uploads to the registration.

The rest of the registration is the same for both methods: a single redirect URI, `https://<gateway>/oauth/callback`, and an assignment to the users or groups who should have gateway access.